**`Tunnels.RevealToken` and `Tunnels.RotateToken` in the Anthropic Go SDK**

`client.Beta.Tunnels.RevealToken` reveals a tunnel's token by calling POST /v1/tunnels/{tunnel_id}/reveal_token. `client.Beta.Tunnels.RotateToken` rotates the token by calling POST /v1/tunnels/{tunnel_id}/rotate_token. These beta methods each take a context, the tunnel ID and their own params struct. Their return type is `*anthropic.BetaTunnelToken` rather than `*anthropic.BetaTunnel`, followed by an error.

```go
var body anthropic.BetaTunnelRevealTokenParams
token, err := client.Beta.Tunnels.RevealToken(ctx, tunnelID, body)

var params anthropic.BetaTunnelRotateTokenParams
token, err = client.Beta.Tunnels.RotateToken(ctx, tunnelID, params)
```